Kenji, a data analyst, has run his sales-reporting skill on three test prompts and now wants checks that a colleague or a script could mark as passed or failed without arguing about taste.

Agent Skills evals use assertions for this: verifiable statements about what the output should contain or achieve. Good ones have at least one of three properties:

- **Programmatically verifiable:** `"The output file is valid JSON"` can be confirmed by code.
- **Specific and observable:** `"The bar chart has labeled axes"` names something a grader can look at and find or not find.
- **Countable:** `"The report includes at least 3 recommendations"` is settled by counting.

Kenji tests each draft against that list. His skill writes a JSON file, a chart and a short report, so he adds all three statements to the `assertions` of the matching test cases in `evals/evals.json`.